Priya, a VP of engineering, had budget approval to roll out Claude Code to several hundred developers but could not decide which group should run the tooling. Security, platform and individual product teams all had a claim.

Anthropic's May 14, 2026 article "How Claude Code works in large codebases" reports where this work usually lands. The teams that manage Claude Code tooling and adoption tend to sit under developer experience or developer productivity. That function is typically the one responsible for onboarding new engineers and building developer tooling.

Anthropic describes this as a tendency among the teams doing the work as of the article's date. It also observed that the fastest-spreading rollouts invested in infrastructure before broad access, with a small team or even one person wiring up the tooling first. Priya could therefore assign that early setup to her developer productivity group.